**Allowing a host in Claude Tag can stop some methods**

Suppose only the environment permitted `POST` requests to a host, and a Claude Tag Bundle then gains an entry allowing that named host with default settings. The `POST` requests stop. By default, allowing a named host covers just `GET`, `HEAD` and `OPTIONS`, and any other method that nothing but the environment allowed is cut off. This is how an allowing Bundle Domain behaves when it is added with Create Bundle Domain in the beta organization part of the Claude API.